**I'm building my first live transcript app on Zoom Realtime Media Streams. My impression is that I should use the SDK rather than handling the sockets myself. Is that right?**

For most projects, yes. The zoom-rtms skill in the partner-built Zoom Plugin treats SDK versus manual WebSocket implementation as the main decision point for Zoom RTMS, and it rates the SDK as best for most use cases. With the SDK, the WebSocket complexity is handled for you, reconnection is automatic, and you write less code. Going manual gives you full control over the protocol, but you have to build reconnection yourself and write more code, so the skill reserves that route for custom requirements. The two paths are covered in `examples/sdk-quickstart.md` and `examples/manual-websocket.md`.